# Learning mode in the claude-for-legal Law Student Plugin

The Law Student Plugin is part of claude-for-legal, a GitHub repository published by Anthropic. Its audience is law students from 1L, the first year, through bar prep. The plugin's README opens by calling its approach "learning mode, not answer mode." It covers Socratic drilling, case briefing, outline building, flashcards, IRAC grading (IRAC being the issue, rule, application, conclusion structure of a legal essay), cold-call prep, writing feedback, and exam forecasting based on a professor's past exams.

Learning mode sets the character of everything the plugin produces. According to the README, each output is a study scaffold and not a model answer. The plugin gives structure to a student's thinking, questions the student Socratically and points out errors. It leaves the outline, the brief and the essay to the student, on the reasoning that writing them "would defeat the purpose." Citations that appear in study materials carry tags marking them for verification.

Two questioning skills show the idea at work. With `/law-student:socratic-drill [subject]`, the skill poses a question, the student responds, and the skill pushes back, all without supplying the answer. With `/law-student:cold-call-prep [case]`, the skill anticipates what a professor might ask about a case when calling on a student in class, then drills those questions.

The README names `/law-student:legal-writing [path-or-paste]` as the strictest of the group. It accepts any draft, comments on its structure and identifies the weak parts. It does not rewrite under any circumstances. A student who asks for a rewrite receives a polite refusal, together with an offer of more specific structural feedback, and the README describes that response as a feature.